A platform engineer may want a merge held back according to what Claude's PR review found. The findings alone won't do that, since they carry no power to block a pull request or to approve one. The data to build such a gate on is the machine-readable tally of severity counts that the check run publishes. A code owner's approval, enforced by branch protection, is still required for the pull request.